**`evaluated_permission` of `"ask"` on a custom tool call**

`"ask"` on a Claude Managed Agents `agent.custom_tool_use` event requires an approval decision. A client on the Anthropic Python SDK (beta) first sends `user.tool_confirmation` with `result` set to `"allow"` or `"deny"`. It runs the tool and sends a result only if the call was approved. You write `approved_by_user` and `call_tool`.

```python
approved = approved_by_user(event.name, event.input)
client.beta.sessions.events.send(
    session.id,
    events=[{
        "type": "user.tool_confirmation",
        "tool_use_id": event.id,
        "result": "allow" if approved else "deny",
    }],
)
if approved:
    client.beta.sessions.events.send(
        session.id,
        events=[{
            "type": "user.custom_tool_result",
            "custom_tool_use_id": event.id,
            "content": [{"type": "text", "text": call_tool(event.name, event.input)}],
        }],
    )
```